**`BetaMCPToolsetParam`: fields and placement**

`anthropic.BetaMCPToolsetParam` is the toolset half of the Claude API's MCP connector (beta) in Anthropic's Go SDK. It is placed in `Tools`, a `[]anthropic.BetaToolUnionParam`, under the `OfMCPToolset` member. `MCPServerName` names a server from `MCPServers`. Two more fields are available: `DefaultConfig`, and `Configs` for per-tool settings.

```go
Tools: []anthropic.BetaToolUnionParam{
    {OfMCPToolset: &anthropic.BetaMCPToolsetParam{MCPServerName: "my-server"}},
},
```

Requests with this entry go through `client.Beta.Messages.New` with `AnthropicBetaMCPClient2025_11_20` in `Betas`.